"Could we identify users by email instead of employee number while we're in there?" A developer at a surveying firm proposes this during the work of putting the login service behind HTTPS, which the upgrade of self-hosted Claude Managed Agents from 0.17.0 or earlier requires for an `http://` issuer.

That change should stay out of the move. The server records who owns a resource by two values: the `name` of the issuer entry, which configures the identity provider, and the caller's subject. The subject is the ID that `subject_claim` selects.

Keep the same provider, entry `name`, and subjects. Otherwise, surveyors can lose access to their own resources or take over someone else's. Before switching, check that every caller has the same subject at the HTTPS address. If any differ, stop and follow the documentation in the new archive.